Classified ads on a used-furniture marketplace get a one-word category from Claude Sonnet 4.6, with no reasoning step and a tiny cap on reply length. The developer assumes that the upgrade to Claude Sonnet 5.6 is a one-string edit.

Setting the model ID to `claude-sonnet-5-6` is only the start. The developer also confirms support in five places: the platform, the deployment, the region, the SDK and any gateway in front of the API.

Thinking is always on in Claude Sonnet 5.6, even in requests that don't ask for it. Code that ran without thinking, from any starting model, moves to adaptive thinking at `low` effort:

```json
{"output_config": {"effort": "low"}}
```

That code also needs a higher output limit, so the developer raises `max_tokens` above the value that was sized for a single word.